A usage report that splits prompt and completion tokens into subcategories shows blanks in those columns for Claude calls made through an OpenAI SDK. Only the overall prompt, completion and total counts are available from Anthropic's OpenAI SDK compatibility layer on the Claude API. The blanks are expected behavior and appear on every response, because the layer always leaves `usage.completion_tokens_details` and `usage.prompt_tokens_details` empty.